Staff at a community radio station type small website requests into a form, and a Python backend should hand each one to an agent whose session already has the site's repository mounted. The developer is unsure what shape the request must take.

Instructions reach a Claude Managed Agents session (beta, header `managed-agents-2026-04-01`) as events. The Python call is `client.beta.sessions.events.send`, with the session ID first and a list in `events`. Each event has `"type": "user.message"`, and its `content` is a list of blocks, where a text block pairs `"type": "text"` with the words in `"text"`:

```python
client.beta.sessions.events.send(
    session.id,
    events=[
        {
            "type": "user.message",
            "content": [
                {
                    "type": "text",
                    "text": "Update the weekend schedule page, commit it to a new branch, and push it.",
                },
            ],
        },
    ],
)
```

The backend places each form submission in that `"text"` field.